**Reference Table: Where Each MCP Tunnel Credential Comes From**

Deploying MCP tunnels on Claude Platform with Docker Compose involves several values with different origins. The feature is in research preview, with access requested at https://claude.com/form/mcp-tunnels. Claude Enterprise customers have their own MCP tunnels offering.

| Variable | Read by | Origin |
|---|---|---|
| `ANTHROPIC_FEDERATION_RULE_ID` | `setup` | The `fdrl_...` ID of your federation rule |
| `ANTHROPIC_ORGANIZATION_ID` | `setup` | Your organization ID, recorded with the rule ID |
| `ANTHROPIC_IDENTITY_TOKEN` | `setup` | An OIDC JWT from the host's identity provider |
| `TUNNEL_TOKEN` | `cloudflared` | Fetched by `setup`, or copied from the Claude Console |

**The rule.** Either turn on **Set up programmatic access** when creating the tunnel in the Console or, if `setup` will create the tunnel, define the rule on the Workload identity page (`platform.claude.com/keys/workload-identity`). The audience requested when minting the JWT has to equal the rule's audience.

**The `setup` service.** Started by `docker compose run --rm setup`, it runs the `us-docker.pkg.dev/anthropic-public-registry/images/mcp-proxy` image with `entrypoint: ["/setup"]` under `profiles: ["setup"]`. Its command, `init --api-url=https://api.anthropic.com --output=dir:/data --token-version=1`, writes to the `./data:/data` mount.

**The tunnel token.** After setup, load it and start the stack:

```bash
export TUNNEL_TOKEN=$(sudo cat data/tunnel-token)
docker compose up -d
```

`cloudflared` then runs `tunnel --no-autoupdate run --url http://localhost:8080` and reaches the proxy through `network_mode: "service:mcp-proxy"`. The proxy reads `./data` and `./config/mcp-proxy.yaml` through read-only mounts.

**Without programmatic access.** No `setup` service exists in the manual flow. The tunnel must be created in the Console, the token comes from there, and you generate the CA and server certificate and register the CA in the Console yourself.